Notion product manager Eric Liu explained the value of making Claude available inside Notion this way: "The benefit of bringing in Claude is people trust the intelligence of the model and the experience." He said it in a Q&A with Anthropic about External Agents, the feature Notion built on Claude Managed Agents, when asked why Notion chose to offer Claude-branded agents in its product.